A support team supervisor at a software company has a draft memo about a new ticket-routing process. It runs long, hides the start date in the last paragraph, uses phrases like "it has been decided," and gives no link to the process document. She wants to know what standard Claude is told to follow when writing this kind of memo with Anthropic's internal-comms skill.

The file `skills/internal-comms/examples/general-comms.md` in the anthropics/skills repository on GitHub applies to internal messages outside the 3P update, newsletter, and FAQ formats. It sets five principles: be clear and concise, use active voice, put the most important information first, include relevant links and references, and match the company's communication style.

Applied to her memo, those principles mean trimming the text, naming who made the decision, opening with the start date, linking the process document, and sounding like her company's other messages.